**Hiding a widget-only helper tool from Claude**

Some tools on an MCP server exist only to hand large blobs, like geometry or image bytes, to the in-chat widget, and Claude does not need that data. To leave such a helper out of the tool list that Claude sees, the server marks it with `_meta.ui.visibility: ["app"]`. The instruction comes from `payload-budgeting.md`, a reference file of the `build-mcp-app` skill within the mcp-server-dev plugin in the anthropics/claude-plugins-official repository.